**Q: All I have is a session ID from Claude Managed Agents. How do I turn that into a URL for its trace?**

Combine the session ID with a workspace segment in this pattern:

`https://platform.claude.com/workspaces/<workspace>/agents/sessions/<session ID>`

The `<workspace>` part depends on where the API key belongs. Use the word `default` for a key in the Default workspace, and use the workspace ID for a key in any other workspace. In PHP, after `$client->beta->sessions->create()` has returned `$session`:

```php
$workspace = 'default'; // use your workspace ID if the key is not in the Default workspace
echo "https://platform.claude.com/workspaces/{$workspace}/agents/sessions/{$session->id}\n";
```

Holding the workspace in a variable lets one script serve keys from different workspaces.